Delaware corporations, LLCs and LPs share a state but differ in their filings, their deadlines and what happens when one is missed, according to Anthropic's corporate-legal plugin. Lumping them together as one "Delaware entity" is described there as an error both common and consequential. Two rules for Claude follow: check the type in the entity table before any deadline is computed or reported, and never carry a date across entity types within one state. Both appear in the entity-compliance skill, which ties filing calendars to entity type as well as jurisdiction.